The week before term, a culinary school lecturer named Omar needs a slide deck, a revision handout, two classroom activities, and a test on food costing. He generated each in a separate AI chat, and now they read as if four strangers wrote them for four different classes.

Omar's need is covered by the Claude Academy course "AI Fluency for educators." It teaches participants to create lecture slides, study guides, in-class exercises, and assessments through collaboration with AI, and to ground that collaboration in the teaching context they have established. In the course, that context is captured in a reusable document recording the teacher's pedagogical values, constraints, and student profile. Omar would set out his context first, then produce the deck, handout, activities, and test from that same foundation.